Some results read more clearly as a chart than as a table. In those cases the chart type is chosen with the `data-visualization` skill, and the output takes one of two forms: a visualization generated in Python, or one built into an HTML dashboard. Anthropic's Data Analyst plugin gives Claude this guidance in "Visualize Where Helpful," the sixth step of its `/analyze` skill.